**Which Claude models enforce the history-editing check for everyone?**

*We're choosing a model for an agent that rewrites old turns. Where is the thinking-signature 400 unavoidable by default?*

The history-editing check (preserved thinking) rejects a request with a 400 when the system prompt, tools or an earlier message changed after a thinking block was produced. Every account is subject to it on four models: Claude Fable 5.2, Claude Mythos 5.2, Claude Opus 5.6 and Claude Sonnet 5.6. Claude Mythos 5.1 joins them on three platforms: the Claude API, Vertex and Foundry. With any of these combinations, an agent that edits history and resends the old thinking blocks should expect the "bound to a different conversation" error. Message Batches API items are handled differently when `prefix_mismatch_behavior` is left unset.